**Q: Does a process-only MCP proposal need conformance tests? And does the new release cycle need new publishing tools?**

The answer to both is no. SEP-3398 (Release Cycle Updates), the Model Context Protocol proposal accepted 2026-10-14, states that Process SEPs are exempt from protocol conformance-test requirements. SEP-3398 is itself a Process SEP: it changes contribution and release processes and introduces no protocol messages or schema changes, and its implementation consists of contributor documentation and operational setup. Existing release tooling can continue to perform publication, and release-day materials such as the dated specification and release notes go out through the existing release procedures.